**Can't I just paste a Sentry API token into the vault instead of doing the OAuth login for the Sentry autofix quickstart?**

No, the hosted Sentry MCP server will reject it. The mismatch is in the header: that server takes user tokens only as `Authorization: Sentry-Bearer`, and a Managed Agents vault credential of type `static_bearer` sends plain `Bearer`. For that reason the quickstart signs in with OAuth, and its guidance is not to switch the credential type:

```bash
npm run sentry-login
```

The same command cures a server exit with "no Sentry credential", which means the login never ran or ran against a different vault. Running it again replaces the old credential.